**Q: Team plan here. Only "Download files" shows up on the Dispatch card. Bug?**

That's expected. For data from Dispatch, the retired Claude Cowork beta feature, "Download files" is the only option on Team, Enterprise, and Free plans. It's also the only one for accounts with zero data retention or other compliance restrictions. Clicking it in Claude Desktop under Settings > Desktop app saves a zip file to your Downloads folder, containing your Dispatch memory, chat history, and a list of scheduled tasks. "Download files" is available on every plan, with one exception: organizations with the HIPAA configuration applied can use neither "Download files" nor "Copy to project."